The redirect URI entered for a Linked billing (beta) OAuth app is an address inside the developer's product. Once a customer approves, the browser is sent there. The developer supplies it after clicking **Create** on the OAuth apps page of the Claude Console (platform.claude.com/customers/oauth-apps), and it has to satisfy the redirect URI rules of Claude Platform OAuth. The resulting app, which is the product's registration with Anthropic, ties that address to a client ID.